**Four Families of Slack Search Modifiers Compared**

A modifier is a short token added to a Slack query to restrict what it matches. The slack-search skill, part of the partner-built Slack plugin in the GitHub repository anthropics/knowledge-work-plugins, groups its modifiers by what they restrict. Four of those groups are compared here.

| Family | Modifier | Effect |
|---|---|---|
| Location | `in:channel-name` | Searches within a specific channel |
| Location | `in:<#C123456>` | Searches a channel by ID |
| Location | `-in:channel-name` | Excludes a channel |
| Location | `in:<@U123456>` | Searches DMs with a user |
| Content | `is:thread` | Only threaded messages |
| Content | `has:pin` | Pinned messages |
| Content | `has:link` | Messages containing links |
| Content | `has:file` | Messages with file attachments |
| Content | `has::emoji:` | Messages with a specific reaction |
| Date | `before:YYYY-MM-DD` | Messages before a date |
| Date | `after:YYYY-MM-DD` | Messages after a date |
| Date | `on:YYYY-MM-DD` | Messages on a specific date |
| Date | `during:month` | Messages during a month, as in `during:january` |
| Text | `"exact phrase"` | Matches an exact phrase |
| Text | `-word` | Excludes messages containing a word |
| Text | `wild*` | Wildcard match |

The IDs `C123456` and `U123456` are placeholders. Several details are easy to miss. The same `in:` prefix points to a channel when the ID follows `#` and to direct messages when it follows `@`. A leading `-` means exclusion in two families, removing a channel in one and a word in the other. Three of the date modifiers take a full date, while `during:` takes a month name. The wildcard needs a minimum of 3 characters before the `*`.